**Q: Hi! Building a podcast cataloguer with Claude. Each episode needs a running time, a link and a unique ID, and I'd love to cap titles at 80 characters. Which parts can the schema handle?**

Three of the four. In a schema for Claude structured outputs (the Claude API's JSON outputs and strict tool use), string fields support these formats: `duration`, `uri`, `uuid`, `date`, `time`, `date-time`, `email`, `hostname`, `ipv4` and `ipv6`.

```json
{
  "type": "object",
  "properties": {
    "title": {"type": "string"},
    "length": {"type": "string", "format": "duration"},
    "link": {"type": "string", "format": "uri"},
    "id": {"type": "string", "format": "uuid"}
  },
  "required": ["title", "length", "link", "id"],
  "additionalProperties": false
}
```

The title cap is the missing piece: `maxLength` and `minLength` are not supported string constraints, so check title length after the response arrives.